Tagging Claude in the channel is how a person finds out what Claude has remembered there, and it is also how a person changes it. Reading and updating are open to anyone, not only to whoever gave an instruction first. The memory in question belongs to Claude Tag, which places Claude in team workspaces such as Slack for Team and Enterprise accounts.